**Can my unattended Claude Managed Agents job just approve every paused tool call?**

*It runs overnight from a C# service with nobody around, so I figured I'd return true for everything and keep it moving.*

Don't do that: a client should never allow every paused call. In Managed Agents (beta), a call with the permission "ask" waits for your decision, and you write the function that makes it. That function takes the tool's name and its input, which in C# is an `IReadOnlyDictionary<string, JsonElement>`, and it either asks a person or applies a rule of yours. When nobody is watching the run, the answer is to deny.

```csharp
bool Approve(string name, IReadOnlyDictionary<string, JsonElement> input)
{
    // Unattended run: deny.
    return false;
}
```

The returned value becomes the "allow" or "deny" `Result` of the `BetaManagedAgentsUserToolConfirmationEventParams` that you send.